**Keeping the whole conversation across tool use turns**

Each new request in a tool use loop should include everything said so far, so Claude's latest reply is saved before anything else is decided. In "Tool search with embeddings," a Python recipe in the Claude Cookbook dated November 24, 2025, the save comes first and the check of `stop_reason`, the field that says why Claude stopped, comes second:

```python
messages.append({"role": "assistant", "content": response.content})

if response.stop_reason == "end_turn":
    ...
```

The reply is stored in the `messages` list under the `assistant` role, with `response.content` as its content.